**Requests retained that never touched a Covered Model**

Two kinds of traffic can become retained for 30 days without anyone calling a Covered Model (a Claude model, such as Claude Fable 5.2, that requires 30-day retention). One is a workspace's requests to other models. The other, possible in the default workspace, is requests from people who didn't pick a workspace. Both follow from enabling workspace 30-day retention in a Claude API organization on legacy zero data retention (Legacy ZDR). Enabling it on a different workspace avoids retaining the second kind.